`sshTransport` is the Claude Desktop setting that chooses which SSH client connects a device to the host of an SSH remote session. On a Windows device that has a usable OpenSSH client, setting it to `system-openssh` moves hosts off Claude Desktop's built-in SSH client and onto OpenSSH. The move lasts: once one connection succeeds with `system-openssh` in place, earlier use no longer keeps any host on the built-in client, even if an administrator removes the setting afterward.